`get_jobs` is the Epiq Discover tool that Claude uses to poll long-running operations on the Epiq Discover eDiscovery platform. Such an operation returns a job handle, and its progress is then checked with `get_jobs`. For short jobs, the `waitUntilDone` option works well. A finished job carries a `downloadHandle`, which points to the job's output.